**Why one self-hosted runner can serve several people's Slack requests**

In a Claude Code self-hosted environment (Team and Enterprise public beta), a runner serves a single owner, yet it may end up running sessions that different people began from Slack. This happens if `--capacity` is higher than one or `--drain-grace-sec` is positive, and the runner is locked to a Claude Tag agent. Channel sessions have no user account, so every one that an agent starts is owned by that Claude Tag agent, regardless of who wrote the message. User-started sessions differ: they are owned by the starting user's account.